**Lecture notes: five steps from suspicion to a count**

One rule explains the whole procedure. Under preserved thinking on the Claude API, a `thinking` block stays valid only as long as the `system` prompt, the `tools` and the messages before it are unchanged. Call that earlier material the prefix. Code that edits the prefix invalidates the block.

The `claude-api` skill in Claude Code turns this rule into a routine, started with `/claude-api preserved-thinking-migration`. Its steps run in a fixed order, and each one answers a different question.

| Order | Step | Question it answers |
| --- | --- | --- |
| 1 | Scope | Is this integration affected? |
| 2 | Find | Where does the code edit the prefix? |
| 3 | Measure | Which conversations lose blocks? |
| 4 | Fix | What replaces each edit? |
| 5 | Report | What changed overall? |

Scope includes three test requests, which confirm that the API reports a deliberate edit. Find works from your own traffic: it captures a few multi-turn sessions, compares consecutive requests, and lists each location in the code that edits the prefix.

Fix does not apply every change and measure once at the end. It replaces an edit with the matching pattern from the guide "Change tools or instructions without failing the prefix check", and it measures again after each replacement. Report then gives every cause, the change made for it, and the counts before and after.

The test requests and the replays used for measuring are real Messages API requests billed at normal rates. The skill states the cost and asks for your approval before it sends them.